On a Thursday morning, a bookshop manager asks how this week compares with last week, and the raw totals look like a collapse. This week's data stops on Wednesday, while last week's runs through Sunday. The merchant agent in Anthropic's anthropics/commerce-agents repository has a rule for this in its `performance-insights` skill: the latest date in a returned series is the latest date the data covers, so a period that runs past that date is partial. The skill gives the agent two options. It can compare the partial period with the matching part of the baseline, here the days through Wednesday in both weeks. Otherwise it says that the comparison is partial against complete and gives both end dates, which for the bookshop are this Wednesday and last Sunday.